**Code review: a session-stop script for a self-hosted Managed Agents environment**

A pull request adds this Python script, which stops one session in a self-hosted Claude Managed Agents (beta) environment. A work item is the queue entry that a worker handles for the session. The author plans to run the script on the worker host.

```python
import os

import anthropic

client = anthropic.Anthropic()

work = client.beta.environments.work.stop(
    os.environ["ANTHROPIC_WORK_ID"],
    environment_id=os.environ["ANTHROPIC_ENVIRONMENT_ID"],
)
print(work.state)
```

**The call itself is right.** It maps to `POST /v1/environments/{environment_id}/work/{work_id}/stop`, which asks the worker in charge of that session to shut it down. The returned work item carries `state`.

**Move it off the worker host.** The deployment notes export `ANTHROPIC_API_KEY` on that machine. Doing so puts an organization-scoped credential within reach of the agent's tool calls. The stop endpoint, like the queue statistics endpoint, takes either the organization API key or the environment key, but the recommended setup is the organization key used from operations tooling elsewhere.

**Supply the work ID after the move.** Off the worker host, nothing populates `ANTHROPIC_WORK_ID`, so the operator must set it to the target item's ID. Look the ID up with List Work Items. That lookup needs a different credential: send the environment key as `Authorization: Bearer $ANTHROPIC_ENVIRONMENT_KEY`, because List Work Items refuses the organization API key.

**Don't read the printed state as completion.** A default stop puts the item in `stopping`. It reaches `stopped` only after the worker notices on its next lease heartbeat, cancels the session's in-flight tool calls, and confirms the shutdown.